"Keep going," "loop until done" and "don't be lazy" are prompt additions you can drop in Claude Code, because current models usually continue through an agreed task without being told. Giving Claude a check to pass is a separate thing and still worth doing. If a run does stop short, reply `continue`. For runs nobody is watching, `/goal` or a `Stop` hook can send Claude back to work.